**Why the hello-world manifest does not list its command**

In the `hello-world` sample plugin, the manifest `.claude-plugin/plugin.json` holds only a name and never mentions `commands/hello.md`, yet `/hello` works after installation. Nothing else supports it either, since the sample uses no scripts, no hooks and no external resources. Placing the markdown file in `commands/` is enough for Claude Code to locate the command by itself. The plugin-structure skill's `minimal-plugin.md`, in anthropics/claude-plugins-official, calls this behavior auto-discovery.